**Why do only some tool confirmations have `session_thread_id`?**

*Listing events for a Bedrock Managed Agents session. Some confirmations and custom tool results include `session_thread_id`, others don't. What decides it?*

Routing does. On `user.tool_confirmation` and `user.custom_tool_result` events in the beta sessions API on Amazon Bedrock, the server fills in `session_thread_id` to record which subagent thread the event was routed to. The value begins with `sthr_`. When the event went to the primary thread instead, the field is omitted.

So in your List Events output, a confirmation or custom tool result that carries the field was delivered to the subagent thread it names, while those routed to the primary thread appear without it.